Sending a new message to the browser page and changing one that has already gone out are the two jobs covered by tools in Anthropic's browser test channel for Claude Code. Delivery to the UI is handled by `reply`, and in-place changes to a previously sent message are handled by `edit_message`. Both tools come with the fakechat plugin from the `claude-plugins-official` marketplace.